A reader who wants to know why Claude Code's plan mode, deferred tool loading, and compaction are designed the way they are can find the reasoning in a claude.com blog post. Its title points to prompt caching, the mechanism that lets the API reuse already processed context and makes Claude Code faster and more cost-efficient. The address is https://claude.com/blog/lessons-from-building-claude-code-prompt-caching-is-everything, and the post is called "Lessons from building Claude Code: Prompt caching is everything".